**`drop_block_probe.py` leaves prefills alone**

`drop_block_probe.py`, the probe script that replays captured Claude API requests to measure preserved-thinking breaks (replayed `thinking` blocks that no longer match their conversation), does not convert an assistant prefill. A captured request whose last message is a prefill goes to Claude Fable 5.2 with it intact, and that model rejects the request with a 400 before the check runs. The probe reports this 400 in its "not evaluated" line.